How does someone get back into your product weeks after creating an account through your Claude connector? They have no password to type, because signing up with Claude didn't create one with you. What they need on your login page, alongside your existing choices, is a Claude sign-in button. Decide as well what happens to such a person if they lose access to Claude. Signing in with Claude is in beta, so its behavior can change.